Reporting on what an organization spends, reading its activity records and keeping its workspaces and membership in order are all jobs that software can do on Claude Platform. Each job has its own interface: the Usage and Cost Analytics API for usage and cost, the Compliance API for activity records, and the Admin API for workspaces, members and invites. To use them, the software presents an Admin API key or a token. Not every credential covers every job, so the choice of credential determines which of these tasks are possible.